**Q: My impression is that the Kpler connector for Claude is meant for people who already work in Kpler regularly. Have I got that right?**

Yes. The Claude marketplace listing says the Kpler MCP connector is built for people "who already use Kpler day-to-day," and it names four roles: analysts, traders, compliance officers, and operators. For these existing users, the connector gives Claude read-only access to Kpler's maritime and commodities intelligence, including trade flows, freight markets, compliance risk and port calls, and it lets them ask about that data in plain English instead of writing API calls or SQL.